A robotics club's coding helper already receives a GitHub repository and an uploaded parts list when each run begins. Now the mentor wants it to carry lessons from earlier build nights too, and wonders whether that needs a separate parameter.

It doesn't. In Claude Managed Agents, persistent notes come from a memory store (public beta), and the store goes into the session's `resources[]` array, right beside `file` and `github_repository` resources. The entry has two required fields: `type`, set to `"memory_store"`, and `memory_store_id`, an ID beginning with `memstore_`.

```python
{"type": "memory_store", "memory_store_id": store.id}
```

This Python entry is complete; `access` and `instructions` are optional extras.

Should the club later move to a self-hosted environment, the mix changes. Self-hosted environments attach memory stores the same way, but `memory_store` is the only resource type they accept, so the `file` and `github_repository` entries could not be used there.